Deploying code is off limits in any Google Cloud project that holds the self-hosted Agent Proxy, the proxy's service account or secrets, a runner, or the orchestrator. So is executing code or commands as, or impersonating, three kinds of identity: the proxy's own, the orchestrator's, and any that can access the proxy's secrets or the disk of a proxy, runner, or orchestrator. These limits apply to the roles granted for sessions' calls, and the account they restrict is the Google Cloud identity of the self-hosted Agent Proxy in Claude Code.